Customers of a game localization service submit one job at a time, and an agent produces several translated string files per job. The job page should show exactly the files that this run produced, and the developer has been trying to pick their names out of the agent's messages.

With Claude Managed Agents (beta), each job runs as a session, and the files endpoint can list the files associated with a given session. The session ID goes in the `scope_id` query parameter of `GET /v1/files`. This is how to find what the agent wrote to `/mnt/session/outputs/`. The cURL request sends three headers: `x-api-key`, `anthropic-version: 2026-10-21` and `anthropic-beta: managed-agents-2026-04-01`.

```bash
curl "https://api.anthropic.com/v1/files?scope_id=$SESSION_ID" \
  -H "x-api-key: $ANTHROPIC_API_KEY" \
  -H "anthropic-version: 2026-10-21" \
  -H "anthropic-beta: managed-agents-2026-04-01"
```